Lindiwe administers Claude Code for an engineering department and has narrowed the model choices so that only an older Opus model is left. A developer asks what happens under that restriction when one of his requests gets flagged: does it simply end in a refusal?

Claude Code version 2.1.314 changed this. Flagged requests now retry on another model rather than ending in a refusal when the configuration leaves only an older Opus model, or none. Three controls can create that situation: `ANTHROPIC_DEFAULT_OPUS_MODEL`, `availableModels` and `deniedModels`. Whichever of the three Lindiwe used, the change covers her setup. It equally covers a department whose configuration leaves no Opus model at all. She can tell the developer that from 2.1.314, his flagged request is retried on another model.